`repo` is an optional parameter of the `claude://code/new` link, which opens the Claude Code new-session composer in the Claude mobile apps for iOS and Android. It pre-selects a GitHub repository, given in owner/name format and matched case-insensitively. The slash is URL-encoded as `%2F`. The parameter is ignored if the repository isn't in the user's connected GitHub account, and the link needs Claude Code access.

```
claude://code/new?repo=anthropics%2Fclaude-code
```